`compaction_block_misplaced` signals a position problem in on-demand compaction, the Claude API beta (`compact-2026-09-04`) in which Claude summarizes a conversation on request into a signed `compaction` block. The API answers with this 400 error when any summarized message is still ahead of the block. The fix is to remove those messages and open `messages` with the block. It can be an `assistant` message of its own, or the first content block of the first message, and that first message may have either the `user` or the `assistant` role.